**When to use message threads**

Message threads (beta, Claude Messages API) are meant for long multi-turn loops, such as an agent's tool loop or a long chat. A thread keeps the conversation on the server for a short time, so each turn sends only new messages. Requests stay small as a result, and time to first token stays lower and steadier as the conversation grows. Without a thread, every turn uploads, validates and tokenizes the whole conversation again.